**`requiredMinimumVersion`**

`requiredMinimumVersion` is a Claude Code managed setting that blocks versions earlier than the one it names, including the versions that ignore `enforceAnthropicSignIn` (the key that requires the organization sign-in).

```json
"requiredMinimumVersion": "2.1.336"
```

Developers on Claude Code's `stable` release channel can't start Claude Code until that channel reaches the required version, so move them to `latest` before deploying the key. Leave it off computers that also run Claude Desktop on the organization's provider.